**Access review: four requests to read Claude rate limits**

An administrator sorted four requests for access to the Rate Limits API. Every ruling follows from one point: these endpoints are part of the Admin API and need Admin API credentials.

**Request A: a reporting service wants to reuse its workspace key.** Declined, because it cannot succeed. Workspace keys, and any other key scoped to a single workspace, don't work here. The accepted options are a Console Admin API key, an access token with the `org:admin` scope, or a personal or service account key scoped to the organization.

**Request B: an operations bot offers its organization-scoped service account key.** The credential type is valid. Such a key carries the permissions of the service account behind it, just as a personal key carries its user's permissions, so the administrator reviewed that account.

**Request C: a contractor with an individual Claude Console account asks how to create an Admin API key.** An individual account can't create one. It must first set up an organization on the Organization settings page, `platform.claude.com/settings/organization`. Since the company already has a Claude Console organization, work on the company's limits uses the Admin API with that organization. The contractor also mentioned an organization on the claude.ai Team plan, and the Admin API isn't available to organizations on that plan.

**Request D: a group on Claude Models on Google Cloud (Anthropic managed) asks for an Admin API key.** No such key is used there. The group authenticates with the platform's credentials and sends requests to the platform's base URL instead of `https://api.anthropic.com`. The endpoints it can call on that platform are the ones that read limits.